**Briefing: Anthropic's token-saving API release of March 13, 2025**

On March 13, 2025, Anthropic announced a set of updates to the Anthropic API for Claude 3.7 Sonnet. The three main items were cache-aware rate limits, simpler prompt caching and token-efficient tool use, and a new `text_editor` tool came with them. Anthropic said the updates would let developers process more requests within their existing rate limits and reduce costs with minimal code changes. The features were available that day to all Anthropic API customers.

*Rate limits.* Prompt caching stores context so that it can be reused between API calls. Under the new rule, tokens read from the prompt cache stopped counting against the Input Tokens Per Minute (ITPM) limit for Claude 3.7 Sonnet on the Anthropic API. The Output Tokens Per Minute (OTPM) limit did not change.

*Tool calls.* Claude 3.7 Sonnet gained a token-efficient way of calling tools, released in beta. According to Anthropic, it cut output token consumption by up to 70%. The average reduction among early users was 14%.

*Editing.* The `text_editor` tool was built for applications in which a user works on a document together with Claude. It lets Claude make targeted edits to specific portions of text in source code, documents or research reports. Anthropic said that this approach lowers token consumption and latency while increasing accuracy.

The rate-limit change concerned input tokens, while the figures for token-efficient tool use concerned output tokens.